**Getting Claude's answer for one test case**

Before anything in a prompt evaluation can be graded, one test case (a sample input from the dataset) has to be merged with the prompt template and sent to Claude. In Python, an f-string places `test_case["task"]` under the line "Please solve the following task:", and two course helpers do the rest: `add_user_message` puts the prompt in the message list and `chat` produces Claude's output. The Claude Academy course "Building with the Claude API" names the function that does this `run_prompt`.

```python
def run_prompt(test_case):
    prompt = f"""
Please solve the following task:

{test_case["task"]}
"""
    messages = []
    add_user_message(messages, prompt)
    output = chat(messages)
    return output
```